**We read an "enable fallback" value from a settings service at startup and cache it for all our Claude API workers. It keeps things tidy. Any downside?**

There is one, and it's silent. A shared flag or cached setting can drift, and when it does, a request can go out uncovered with no error to tell you. Fallback is what sends a request to another model after a safety classifier declines it, so an uncovered request that gets refused simply ends with `stop_reason` set to `refusal` and an HTTP 200 status.

The recommended practice is to set fallback on the request itself. Each call then carries its own setting instead of relying on a value that one worker cached earlier and that may no longer match what you intended.